**Which system URLs should I put on LOINC, SNOMED CT, RxNorm and ICD-10 codes in FHIR?**

The fhir-developer skill in Anthropic's Claude for Healthcare plugin, kept in the anthropics/healthcare GitHub repository, lists one URL for each of these four coding systems. LOINC uses `http://loinc.org`. SNOMED CT uses `http://snomed.info/sct`. RxNorm uses `http://www.nlm.nih.gov/research/umls/rxnorm`. ICD-10 uses `http://hl7.org/fhir/sid/icd-10`. The URL goes in the `system` field of a coding, next to the `code` itself. A LOINC code for systolic blood pressure, wrapped in a CodeableConcept, looks like this in the skill:

```json
{"coding": [{"system": "http://loinc.org", "code": "8480-6"}], "text": "Systolic BP"}
```